A volunteer named Odile is organizing a charity run. She opens Claude and types whatever comes to mind: first a question about water stations, then a correction about the route length, then the fact that children will take part. A dozen exchanges pass before she has a usable plan.

Planning a conversation before starting it reduces the number of back-and-forth messages needed, which matters because the number of messages she can send varies with her Claude plan. Before typing, Odile can ask herself three things. What specific information or assistance does she need? Can several related questions be combined into one message? Is there background that she can provide upfront? Her opening message could then state the route length, the expected crowd and the presence of children, and ask about water stations, signage and volunteer shifts together.